A research agent for a journalism tool delegates to subagents and makes many tool calls. The developer raised it to a top thoroughness setting but kept the 4,096-token output limit from an early prototype, and now needs a sensible number to replace it.

When Claude Opus 5 or Claude Opus 4.8 runs at `xhigh` or `max`, the two highest levels of the effort parameter that controls token spending, `max_tokens` should be large. The model needs that room to think and to act across subagents and tool calls. A reasonable default is to begin at 64k tokens and tune from there.

A Messages API request body with that starting point:

```json
{
  "model": "claude-opus-4-8",
  "max_tokens": 64000,
  "output_config": {"effort": "xhigh"},
  "messages": [{"role": "user", "content": "Trace the history of the city's tram network."}]
}
```

The same starting value applies with `claude-opus-5` as the model.